**Q: I think the initiating-coverage template splits risks into company ones and industry ones and keeps each write-up to a few sentences. Is that so, and how many do I need?**

That's so. The Investment Risks section of the Equity Research Initiation Report Template, in Anthropic's anthropics/financial-services repository, has two groups. Company-Specific Risks number 3-5 in total, with example titles "Customer Concentration" and "Execution Risk on Product Roadmap". Industry/Market Risks number 2-4, with example titles "Regulatory Uncertainty" and "Intense Competition". Each risk gets a description of 2-3 sentences. The format shown for the first company-specific risk asks for a description of the risk, quantification if possible, and mitigating factors.